The `tokens` object in the Claude Code Analytics API belongs to a single Claude model: it sits in an entry of the `model_breakdown` array beside a `model` identifier such as `claude-opus-5`. It has four counts. `input` and `output` give input and output tokens, while `cache_read` and `cache_creation` give cache-related token usage for that model. These two fields from one entry returned by this Admin API show the shape:

```json
"model": "claude-opus-5-6",
"tokens": {
  "input": 100000,
  "output": 35000,
  "cache_read": 10000,
  "cache_creation": 5000
}
```